A backend engineer, Sofia, runs a service that tags incoming support tickets by calling Claude Haiku 4.5 through Anthropic's API. When she heard that the model had been pulled from the Claude apps at the end of October 2026, she worried that her requests would need a new model.

Claude Platform (API) was not part of that change, and Claude Haiku 4.5 is still available there. What happened on October 29, 2026 was narrower: Anthropic removed Haiku 4.5 from the model selector, the in-app menu for choosing a model, in chat, Claude Cowork, and Claude Design on the Free, Pro, and Max plans, including Claude Desktop and Claude Mobile. Claude Haiku 5.5 replaced it in that menu. Sofia's ticket service can go on using Haiku 4.5 through the API. Claude Code and the Team and Enterprise plans were likewise unaffected.